Whether QuickDesign captions read as single words, short phrases or whole sentences depends on one number. Full sentences need 8 to 12 words on a line, phrases need 3, and TikTok-style single-word captions need 1. In the QuickDesign CLI that number is passed to `quickdesign video subtitle` through the `--words-per-line` flag, as in this call for sentence-length captions:

```bash
quickdesign video subtitle ./final.mp4 --words-per-line 8 -o ./final-subbed.mp4 --wait
```